A `command` hook, a shell command defined in settings or in a plugin's hooks file, can change Bash, PowerShell, Monitor, Edit, Write, and NotebookEdit calls in Claude Code's auto mode without the denial "a hook changed this call's input after auto mode reviewed it." This applies in the sessions that show that text: interactive terminal and VS Code sessions on a direct connection to the Anthropic API. The denial can still appear, for example when any hook changed an earlier call in the same Claude response, or when a Bash command asks to run outside the sandbox.